**The "Remove" option for saved cards in Claude**

"Remove" is found in the three-dot menu (More actions) next to a saved card in Settings > Billing, and it takes that card off a web-purchased Claude Pro, Max, or Ultra plan. Two limits apply. The default payment method can't be removed until another card has been made the default, and a card can't be removed while the subscription or an unpaid invoice is still using it.